A freelance motion designer moves between several programs in a single week, one for 3D scenes, one for music and one for layouts, and wonders whether her AI assistant can work with any of them. Anthropic's Claude changelog announced new connectors for creative tools, which let people connect Claude to the software they already make things in. A connector is a link between Claude and another application.

The announcement named eight: Ableton, Adobe for creativity, Affinity by Canva, Autodesk Fusion, Blender, Resolume Arena and Wire, SketchUp, and Splice. To find out whether her own setup is covered, she compares her programs against that list. The connectors are added from Claude's connector directory; the changelog entry's image shows that directory with Blender connected and Adobe ready to add.